`read:org_audit` is one of two scopes that allow a Compliance Access Key to read Security posture results, the evaluated security controls that Claude Platform's Compliance API returns for an organization. The other is `read:compliance_org_data`. Holding one of them is enough, and the key does not need both. The scope has a companion condition: the key must also cover the organization whose ID appears in the path `/v1/compliance/organizations/{organization_id}/security_posture`.